**Messages landing in the old terminal after a move to the background**

A conversation moved to the background in Claude Code keeps running without a terminal attached, yet before v2.1.260 the terminal it left could still receive messages meant for it. A session that had contacted the conversation earlier kept sending to that terminal, which could also appear as an extra interactive session with the conversation's name. Claude Code v2.1.260 ended both problems: messages stopped arriving at the former terminal, and other sessions' agent listing held a single entry, the background session. The change was part of agent view, a research-preview feature.